A backend developer at a logistics company was reading the official guide for calling Claude from Ruby and found a paragraph that she thought was unclear. She cloned the GitHub repository anthropics/anthropic-sdk-ruby, planning to fix the wording herself, and wanted to know where the guide lives and how to get it changed.

The documentation for the Anthropic SDK for Ruby, the library that gives Ruby applications access to the Claude API, lives at platform.claude.com/docs/en/api/sdks/ruby. The repository's CONTRIBUTING.md names one route for proposing changes to it: "To suggest changes, open an issue." Her next step is therefore to write up the unclear paragraph and her proposed wording as an issue.